**Adding an identity provider to a tunnel managed by Argo CD**

Automated sync must be off while an Argo CD deployment of a Claude Enterprise MCP tunnel receives a route to its OAuth authorization server, and every cluster running the stack needs the change. Choose the target carefully, ideally an address with nothing but OAuth endpoints: all paths on the routed host and port become reachable by Claude and by any process that reaches the proxy. The new entry joins MCP server routes such as `docs: http://docs-mcp.example.corp:8080` in the chart values. As with Helm and `kubectl apply`, the key is `gateway.config.routes`.